The catch-all branch in a theater's stage-lighting controller currently says "run it anyway". The controller, written in Rust, lets an agent in a Claude Managed Agents session (beta) trigger cues through custom tools, and that branch fires whenever a request is neither clearly allowed, paused nor denied.

That default should be reversed. `evaluated_permission` on an `AgentCustomToolUse` event is optional, and a call whose value is `None`, or anything besides `Allow`, `Ask` or `Deny`, should not be executed. The Rust SDK's `anthropic::Error::other` lets the loop stop with a readable reason:

```rust
use anthropic::types::beta::sessions::events::BetaManagedAgentsAgentEvaluatedPermission as Permission;

match &call.evaluated_permission {
    Some(Permission::Allow) => { /* run the tool and send its result */ }
    Some(Permission::Ask) => { /* confirm, then wait for the server's echo */ }
    Some(Permission::Deny) => {} // the server answers it
    other => {
        let problem = format!("Not running {}: its permission is {other:?}", call.id);
        return Err(anthropic::Error::other(problem));
    }
}
```

Returning this error ends the client's loop only. The session stays open.